**Approving an MCP skill without downloading it**

A user can approve a skill from a Model Context Protocol (MCP) server before the host application has fetched any of its files. What the approval attaches to is the skill's manifest, meaning the complete record of file URIs, digests, and sizes. Prefetching at that point is prohibited, as is prefetching on connection or while listing. The Skills extension (`io.modelcontextprotocol/skills`) states this as a MUST NOT for hosts: files are not retrieved ahead of need.